**Worked example: following debt and a lease through the financial-statements skill's formats**

Suppose a company takes out a long-term loan, pays costs to issue it, pays interest, repays some principal, and acquires an asset under an operating lease. The `financial-statements` skill, in the finance plugin of Anthropic's knowledge-work-plugins repository, has a place for each event.

*Borrowing and repayment.* The cash flow reference format puts proceeds from issuance of debt, repayment of debt and payment of debt issuance costs in financing activities, beside stock issuance proceeds, stock repurchases and dividends paid.

*Interest.* The skill's notes on ASC 230 / IAS 7 require interest paid to be disclosed, as with income taxes paid, either on the face of the statement or in the notes.

*Classification of the loan.* Any long-term debt maturing within 12 months is reclassified to current. The balance sheet format shows it as the current portion of long-term debt, among current liabilities such as accounts payable and accrued liabilities. The remainder stays in long-term debt under non-current liabilities.

*The lease.* Operating lease liabilities are also split into a current portion and a non-current line, as deferred revenue is. For the cash flow statement, assets acquired under leases are one of the skill's examples of non-cash investing and financing activities, which are disclosed separately. Stock issued for acquisitions is the other example. The investing lines, by contrast, include purchases of property and equipment, purchases of investments, proceeds from their sale or maturity, and acquisitions net of cash acquired.

The skill is not financial advice, and it says qualified financial professionals should review the resulting statements before use in reporting or filings.